Claude for Education, used through a university-sponsored account, supports both research and writing. For research, Claude can generate research questions from a topic, help analyze academic papers, find gaps in a literature review and suggest methodological approaches. For writing, it can outline papers and essays, give feedback on drafts, help with citations and bibliographies, and suggest ways to improve clarity and structure. Students must follow their university's academic integrity policies and should not use Claude to complete assignments that they are expected to do independently.